**The Folder row after a copy (Claude Desktop 20.3155.0 or later)**

The **Folder** row on a project's page changes after an administrator copies a user's Claude Desktop on third-party (3P) data to a new device. In version 20.3155.0 or later, the row lists the folder that holds the files the user added under **Files**, and those files are no longer listed under **Files**. That folder is one of the project folders the user must select again for each project they use from Chat.